**What to supply when searching a page for elements in the Claude API browser toolset**

A search for page elements in the Claude API's beta browser toolset needs only one piece of information: a description, in natural language, of the element or elements wanted. That text goes in the required `query` string. A second field, `tab_id`, may be added to pick a tab but can be left out. Together the two fields make up the input of the `find` action.

```json
{ "query": "add to cart button" }
```